During a two-week study, Noor interviews shop owners all day and is too tired to update the synthesis at night, so the team's morning stand-up works from old themes.

A scheduled task in Claude Cowork can do the evening pass. Noor either opens Scheduled in the sidebar or asks Claude to set one up. She already saved her synthesis workflow as a custom skill called `/interview-findings`, so her request is:

```
Set up a scheduled task for weekdays at 6pm: check Research/Onboarding-Study-Q2 for new transcripts and re-run /interview-findings, updating the findings doc and noting which themes moved.
```

One condition applies when the study folder is on her computer: the computer has to stay on and awake with the Claude desktop app open, so that Claude can access the folder during the task.